A developer at a property management firm was asked to build a model that turns tenants' repair requests into tidy work orders, and he needed to know the order of steps. Anthropic laid out the process for fine-tuning Claude 3 Haiku in Amazon Bedrock in its July 10, 2024 announcement. First, he prepares a set of high-quality prompt-completion pairs, which show the ideal outputs wanted from Claude for a given task. In his case, each pair would hold a repair request and the work order it should yield. Second, the fine-tuning API uses that data to create his own custom Claude 3 Haiku. Third, he tests and refines the custom model through the Amazon Bedrock console or API. He continues until it meets his performance goals and is ready for deployment.